**Why Claude learns from many kinds of content**

To pick up the patterns and connections that link words and content, a large language model has to learn them from material. For models such as Claude, that material is varied: text is part of it, and so are images and multimedia. Anthropic uses the word "trained" for this learning process, and it refers to the material involved as its training data.